**`/effort` persistence across Claude Code sessions**

The `/effort` command sets how hard the model works in Claude Code, and the levels `low`, `medium`, `high` and `xhigh` stay in place for your next session once chosen this way. Max is the exception: Claude Code keeps it session-only unless it is set through the `CLAUDE_CODE_EFFORT_LEVEL` environment variable. When comparing runs, launch each with the `--effort` flag, or run `/effort auto` for the model default, so that no run inherits a level from an earlier one.